**The Organization view of the Data retention page**

**Organization** is the choice at the top of the Claude Console's [Data retention](https://platform.claude.com/data-controls/retention) page that you select to add cloud resources for Enterprise Frontier Safeguards, in beta on Claude Platform. Two kinds of resource are added in this view. Your own storage bucket is required. Your own encryption key is optional, and a workspace that has none uses an Anthropic-managed key.